**Q: When a second install joins our Claude Enterprise MCP tunnel, it sits idle as a standby until the first one dies, correct?**

That isn't how it works. An install is one copy of the tunnel stack on a cluster or host, and with two of them a request can arrive at either, because any connected tunnel client can receive it.

Two requirements follow. The routes have to be the same on every install, since you can't count on a particular install getting a particular request. Each MCP server also has to accept a request that belongs to a session that started through another install: a session can begin through install A and have a later request come in through install B.